A frontend developer runs `npm install -g @anthropic-ai/claude-code` in one tab and, impatient, sends a task to the background in another. Claude Code fails with `background service exited before it became reachable`, quoting:

```text
Error: claude native binary not installed.
```

He assumes his install is broken and considers wiping it. The real cause is timing. The npm install was swapping out the Claude Code binary at that instant, so the background service, the process that hosts background sessions, ran npm's placeholder in place of the real program and exited.

His first step is to let the install finish and retry. Only if the same line keeps coming back while no install is running does he have a second job: complete the npm install.